The comparative questions in Phase 5 of Optimization Function Selection, a reference in the scientific-problem-selection skill of Anthropic's bio-research plugin, follow a table comparing a scientist's project with two alternatives. They ask which project would be most impactful if all of them work, which has the best risk-adjusted impact, whether the scientist is pursuing the best option, and if not, why. The reference notes that there are sometimes good reasons for a different choice: resources, expertise or timing.